**I built a cost tracker that reads every message my TypeScript Agent SDK session streams. I assumed it captured every API request, including whatever `getContextUsage()` does behind the scenes. Is that right?**

No, it misses some. The default `detail` for `getContextUsage()` is `'full'`, and in that mode Claude Code counts each context category by sending token-counting API requests. Those requests never appear in the message stream, so cost tracking built on the stream won't see them.

On the Anthropic API, token counting isn't billed, so these unseen requests add no charge there. If you would rather send no token-count requests at all, call `getContextUsage({ detail: 'summary' })` on Agent SDK v0.3.257 or later and accept approximate per-category numbers.